A developer on a reporting team asked Claude to update dozens of files that generate an HTML summary and a PDF invoice. Now she faces two chores: reading a very large set of changes, and checking how the generated documents look. The April 14, 2026 redesign of the Claude Code desktop app changed the tools for both.

The diff viewer, which shows what changed in the code, was rebuilt for performance on large changesets and is faster as a result. The preview pane was expanded too. It already ran local app servers, and it now also opens HTML files or PDFs inside the app. She can read through the changes in the diff viewer and then open the HTML summary and the PDF invoice in the preview pane without leaving the app.